Midway through improving a Claude-based recipe assistant, a developer writes a throwaway script counting answers that forget an ingredient. The count makes his second attempt look better than the fourth, which had been leading on the official score.

He is hill-climbing on an eval, meaning he repeatedly changes the app and rescores each variant against fixed cases. In the Claude API skill's `/claude-api hillclimb` workflow, a scratch metric that changes the preferred variant gets folded into the record before any recommendation:

1. Add it to the eval runner's grader so every result row carries it.
2. Declare it in `_state.json` under `metrics`.
3. Re-grade the existing variants in place, so the comparison is apples-to-apples.
4. Rebuild the report and the status table.

Only then does he pick a winner, and anyone can check the ingredient count from the flow directory, `.claude/hillclimb/<flow>/`.